A company that builds a product on Claude may want to pass zero data retention along to the customers it serves. Whether users can steer the model shapes the first move. If they can't prompt or direct it, the company starts by finding out whether Anthropic's terms are needed. If the product is promptable, accepting those terms and checking each customer's eligibility are both mandatory. Only some companies can do this, and only on certain models. Anthropic calls the customers "end customers," and the arrangement is offering zero data retention (ZDR) to end customers.